**Keeping MCP tunnel installs connected during a token change**

To move a Claude Enterprise MCP tunnel to a fresh credential without cutting off any install, let the old and new connect tokens overlap. Switch every install of the tunnel stack first, whether it runs on Helm or Docker Compose. Any install still running on the old connect token loses its connection when that token is withdrawn. For that reason, ask the Owner to select **Revoke** on the old token only after the last install has stopped using it.